**A checklist for explaining a surf shop's tide lookup**

Staring at an empty text field, a surf shop's developer doesn't know what to say about her tide function. A complete `description` for a Claude API tool answers four questions:

- What does the tool do?
- When should it be used, and when not?
- What does each parameter mean, and how does it affect behavior?
- Which caveats or limitations apply?

Anthropic's `get_stock_price` example is a pattern to borrow. It says the tool retrieves the current price for a ticker, that the symbol must be valid on a major US exchange like NYSE or NASDAQ, and that it is for questions about current or most recent prices. On limits, it returns the latest trade price in USD and "will not provide any other information about the stock or company."

Her version states the unit of tide height and that wave size isn't returned.